Reading recorded activity under Enterprise Frontier Safeguards (EFS) depends on the order of two steps. First, the Claude Console organization linked to a Claude Enterprise parent accepts the EFS and Enterprise Data Controls terms. Second, it creates a fresh Console Admin API key and uses it for the Compliance API. That credential covers only the organization it was made in and can't read the parent's other organizations. Reusing a key from before the acceptance risks one of two errors: "Key not restricted to the organization" or "Insufficient scope: Activity Feed".